Jonas administers a company's internal MCP servers and gets the same ticket every week: "the check says I can't log in." The remedy varies with the cause, and the MCP Inspector CLI reports that cause. Exit code `3` means authentication failed or is required, and the `code` field of the JSON error line on stderr names one of five situations:

- `auth_required`: a 401/403 response or an SDK authorization error.
- `oauth_error`: an OAuth error from the authorization server, such as a declined consent or `invalid_grant`.
- `oauth_timeout`: no OAuth callback arrived before the deadline.
- `step_up_declined`: a step-up was declined.
- `insufficient_scope`: a re-authorization still lacks the required scopes.

His ticket form now asks colleagues to rerun their `mcp-inspector --cli` command with `2>&1 | tail -1 | jq .error` appended and to paste the output.